Dmitri maintains a dozen working automations in his team's copy of the email agent demo from anthropics/claude-agent-sdk-demos. Some star or label mail, and others send replies. A colleague wants to add dashboards, and Dmitri fears a week of rewrites.

The migration path in the demo's UI State and Components Specification is backward compatible. Existing actions and listeners continue to work, and all new features are additive, with no breaking changes. The TypeScript types reflect this. `ActionContext` and `ListenerContext` keep their existing members, such as `sendEmail` on the former and `starEmail` on the latter, and each gains a `uiState` property for persistent data. The result types gain an optional field:

```typescript
interface ListenerResult {
  executed: boolean;
  reason: string;
  actions?: string[];
  components?: ComponentInstance[]; // NEW
}
```

Because `components` is optional here and in `ActionResult`, Dmitri's current return values remain valid.